**Low-traffic endpoint, a few Claude Managed Agents webhooks a day. Am I safe from auto-disable because my failure count stays small?**

A small count doesn't protect you, because the rule isn't based on a count. Managed Agents (beta) looks at how long an endpoint has been failing without a break. When deliveries fail continuously for a sustained period, the endpoint is set to `disabled` with the reason `auto-disabled after sustained delivery failures`.

One successful `2xx` response resets the window, which is why a single event that fails now and then can't take the endpoint down. An unbroken run of failures is the risk. If it happens, fix the cause and re-enable the endpoint in Console; events emitted while it was disabled aren't replayed.